Anthropic's code modernization page on claude.com lists how teams are using Claude Code to eliminate technical debt faster, technical debt being the accumulated cost of outdated or hard-to-maintain code. There are five uses: legacy system analysis, systematic transformation, automated testing and validation, security and compliance updates, and documentation generation.